**Q: What does Magnific Agent do when I ask it for something like a launch video?**

Magnific Agent, the Claude-based agent on Magnific's AI creative platform, takes enterprise teams from a creative brief to finished assets in one conversation. A 15-second launch video needs a storyboard, images, video clips and a soundtrack, each from a different kind of generative model. With Claude doing the reasoning, the agent plans those steps and chooses the right generation models. It then calls Magnific's image, video, audio and upscaling tools, reviews what comes back and iterates. Claude's role is to reason and orchestrate, while the generation models that it selects produce the media.